A help-desk assistant vendor wants a quarterly table with a single line per customer. Its current script pulls Claude usage split into time slices and adds the slices up by hand for each customer.

The vendor's customers connect through Linked billing in Claude Platform OAuth (beta), and each one has a user profile. The Usage and Cost Analytics API can return one row per profile directly. With an Admin API credential, call either the usage endpoint or the cost endpoint, group by `user_profile_id` and nothing else, and omit `time_bucket_width`.

Quiet customers need separate handling. A profile gets a row only when it has usage within the requested time range, so one that sent nothing that quarter is absent from the results. If the table must list everyone, the vendor can compare the rows with its stored user profile IDs (`uprof_…`) and add the missing customers itself.